**What's the difference between `recommendation_provisional` and `hard_disqualifier_stopped` when Claude for Manufacturing builds a quote?**

They are intake form flags that the quote-build skill handles differently. When `recommendation_provisional` is true, answers were still outstanding at the time the inquiry was scored. Claude quotes if the estimator says to, and carries those outstanding questions onto the assumptions list, because they are what the price rests on. When `hard_disqualifier_stopped` is true, the plant cannot build the job as specified. Here the skill allows a quote only on an explicit override, and the disqualifying constraint has to appear on the exclusions list.